**Ask Aya by the Numbers: Questions and Answers**

Ask Aya is the AI support tool that the National Domestic Workers Alliance (NDWA) built on Claude. The figures here come from Anthropic's customer Q&A with NDWA's leaders.

**How large is the workforce that NDWA represents?**
It is estimated at 2.2 million nannies, house cleaners, and home care workers. They often work in isolation, without an HR department, and they have few of the protections that other workers take for granted.

**How many workers helped define the problem?**
A thousand took part in NDWA's discovery process, according to Co-founder and President Ai-jen Poo. She said the organization was not sure at first that the solution would be AI. Workers helped shape the questions tested, chose the logo and name, and trained the AI from the beginning.

**How many worker councils are involved, and how often?**
Three councils of elected representatives cover nannies, cleaners, and home care workers. All belong to an AI working group, and they shape product decisions monthly. Chief Strategy and Impact Officer Alistair Stephenson described them as baked into NDWA's working cycles and not a feedback afterthought.

**What happened in beta testing?**
Among beta testers, 93% acted on Ask Aya's advice, and 25% negotiated increases in compensation.

**How does NDWA study impact when it deletes conversation data after seven days?**
Senior director of product Laura Liibbe acknowledged that the loss can be significant for a nonprofit's impact analysis. NDWA compensates by anonymizing and aggregating conversations and by monitoring weekly for themes and key impact indicators. Liibbe considers the tradeoff worth it to protect workers' data.